Rerunning a scripted ultrareview after an early exit costs another free run or more usage credits, since Claude Code launches a fresh review and doesn't resume the first. The first review might be continuing in the cloud, yet its findings won't be delivered to the terminal once the command has exited ahead of them. This applies to ultrareview, a research preview feature, when it is started with the `claude ultrareview` subcommand.